**Course profile: AI Fluency for Scientists (beta), Claude Academy**

AI Fluency for Scientists (beta) is a Claude Academy course for working scientists in the life sciences, whether their work is at the bench, computational or clinical. It requires no AI experience.

**Format**

- Length: 40 lessons, 3 hours in total
- Lesson size: 2 to 7 minutes each
- Style: most lessons are hands-on exercises in Claude
- Credential: no completion badge

**Skills taught**

By the end, a learner can get help analyzing sensitive data without sharing the data. A learner can also ask for answers that are checkable, meaning that the code, assumptions and sources are shown. The third skill is handing off a whole workflow and testing whether the result can be trusted.

**Things built**

1. A workspace where Claude already knows the learner's research, so that the learner stops explaining it.
2. An agent that finds the new papers in the learner's field and reports every week.
3. A five-task benchmark that shows whether a new model is better at the learner's work.

**A sample lesson**

Lesson 11, "Learn how Claude's memory works," takes 3 minutes and belongs to the part of the course called "Give AI the context and goals it needs." In it, learners find out what Claude remembers about them, read and correct it, and decide how they want to manage their context.